A product manager hands Jonas a wish list for a Windows virtual-classroom app: camera and sound controls, screen sharing, text chat, recordings, calling a parent's phone, a drawing board and marking up content. He wants to match each item to a class before estimating the work.

The Zoom Video SDK for Windows organizes such features into helpers, listed in the partner-built Zoom plugin's Windows reference (anthropics/knowledge-work-plugins). `IZoomVideoSDKAudioHelper` covers audio controls and `IZoomVideoSDKVideoHelper` covers video and camera controls. Screen sharing uses `IZoomVideoSDKShareHelper`, chat messaging uses `IZoomVideoSDKChatHelper`, and cloud recording uses `IZoomVideoSDKRecordingHelper`. Phone dial-out belongs to `IZoomVideoSDKPhoneHelper`. The whiteboard is `IZoomVideoSDKWhiteboardHelper`, and annotations are `IZoomVideoSDKAnnotationHelper`. `IZoomVideoSDKCmdChannel` is the command channel, used for custom signaling at up to 60 messages per second.

Several come straight from the `IZoomVideoSDK` singleton, through methods such as `getAudioHelper()`, `getChatHelper()` and `getCmdChannel()`.